# Reference: links and artifacts when a personal Claude account joins an organization

Migrating a personal Claude account into a Team or Enterprise organization affects each kind of link differently, and an artifact can move even when its link breaks.

| Item | Outcome |
|---|---|
| Public share link to a chat | Stops working permanently |
| Published legacy artifact (one made in a chat) | Doesn't move; its public link stops working permanently |
| Public link to an artifact shared with anyone who has the link | Usually stops working; the artifact can still move as a private copy |
| Artifact in the Artifacts tab | Moves as a private copy under a new link, if artifacts are available to you in the organization |
| Claude Data artifacts, other artifacts that store data, and a few other kinds | Don't move |
| Pending share invite | Doesn't move |

Because Artifacts tab copies get new links, old links and the previews inside moved chats may say you no longer have access.

Publishing a legacy artifact isn't available on Team and Enterprise plans. Save a copy of anything you published, and give people another way to reach content you sent out as a public link.

Some shared links may keep working after the move. Turn off sharing beforehand on any artifact you don't want left shared, since you can't change the setting once the personal account closes.

That closure happens when the move finishes, or a few weeks later for Apple App Store subscribers. A closed account can't be opened or exported from. Artifacts that didn't move are deleted with it per Anthropic's data retention practices, along with Claude Docs, custom skills, and Cowork tasks in the cloud.